**The `limit` query parameter when listing spend limit increase requests**

`limit` is an optional numeric query parameter of `GET /v1/organizations/spend_limit_increase_requests`, a beta organization endpoint of the Claude API that lists spend limit increase requests. Its default is 20. The smallest allowed value is 1 and the largest is 1000. This call sets it to 100:

```bash
curl "https://api.anthropic.com/v1/organizations/spend_limit_increase_requests?limit=100" \
    -H 'anthropic-version: 2026-10-21' \
    -H "Authorization: Bearer $ANTHROPIC_API_KEY"
```